**`AnthropicVertexClient` and `AnthropicBedrockClient`: request escaping in C# SDK 13.10.0**

`AnthropicVertexClient` and `AnthropicBedrockClient` kept sending `\uXXXX`-escaped request bodies in version 13.10.0 (2026-11-17) of the Anthropic C# SDK. That release removed the escaping of `+`, `<`, `>`, `&`, `'`, backticks and most non-ASCII text from other request bodies, but a body that the SDK rewrites stayed escaped. The exception also applied to some requests through `AnthropicBedrockMantleClient` and `BetaRefusalFallbackHandler`. Version 13.19.0 (2026-12-09) later removed the escaping from bodies that `BetaRefusalFallbackHandler` rewrites.